**Which tools exist, and which need approval**

Shrinking an agent's power at the tool level means answering two questions. Does the agent need this tool at all? If it does, how are its risky actions approved? Claude Managed Agents (beta) has a setting for each. To keep the tool set as small as possible, turn tools off by default with `default_config.enabled` set to `false` on the agent toolset and switch on just the necessary ones. To control approval, give every tool a `permission_policy`.